The `model` key of `applyFlagSettings()` in the TypeScript Agent SDK (streaming input mode only) applies during the current turn. If Claude is working when you switch, the response already being generated finishes on the old model. The remainder of the turn uses the new model, beginning with the next call Claude Code makes to the model. Subagents keep their own model. Before Claude Code v2.1.212, a switch made mid-turn waited for the next turn.

```typescript
// q is the Query object returned by query()
await q.applyFlagSettings({ model: "claude-opus-4-6" });
```